# How to write a tool loop for Claude Sonnet 5.5 with adaptive thinking (Python SDK)

A tool loop is the code that runs the tools Claude asks for, returns their output, and repeats until Claude answers. This version follows the Claude Cookbook's example for Claude Sonnet 5.5 with the `anthropic` Python SDK. It assumes that `response` holds the first reply, `full_conversation` starts with the user's message, and `run_tool` is your own dispatcher function.

```python
while response.stop_reason == "tool_use":
    full_conversation.append({"role": "assistant", "content": response.content})

    tool_use_blocks = [b for b in response.content if b.type == "tool_use"]
    if not tool_use_blocks:
        break

    tool_results = [
        {
            "type": "tool_result",
            "tool_use_id": b.id,
            "content": json.dumps(run_tool(b.name, b.input)),
        }
        for b in tool_use_blocks
    ]
    full_conversation.append({"role": "user", "content": tool_results})

    response = client.messages.create(
        model=MODEL_NAME,
        max_tokens=MAX_TOKENS,
        thinking={"type": "adaptive", "display": "summarized"},
        output_config={"effort": EFFORT},
        tools=tools,
        messages=full_conversation,
    )
```

1. **Test the stop reason.** Keep looping while `response.stop_reason == "tool_use"`. Any other value marks the final answer. The Cookbook's run finished with `end_turn` after one round of tools.
2. **Record the assistant turn exactly as received.** Thinking blocks carry signatures and must go back unchanged.
3. **Guard against an empty request.** If the stop reason says `tool_use` but no block of that type is present, there is nothing to execute, so the loop breaks.
4. **Return the results together.** Every `tool_result` for that assistant turn goes into one user turn, appended after the assistant turn and before the next call.
5. **Repeat the original settings.** The follow-up call uses the same model, `max_tokens`, `thinking`, `output_config` and `tools` as the first request, and `messages` carries the whole history.

The Cookbook sets `MODEL_NAME = "claude-sonnet-5-5"`, `MAX_TOKENS = 16000` and `EFFORT = "xhigh"`. Thinking tokens count toward `max_tokens`, so that value needs headroom.